**Q: I've built my client credentials provider in the MCP TypeScript SDK, but where does it go? On the `Client`?**

It goes on the transport, as the `authProvider` option, and the `Client` then connects through that transport:

```typescript
import {
  Client,
  ClientCredentialsProvider,
  StreamableHTTPClientTransport,
} from "@modelcontextprotocol/client";

const provider = new ClientCredentialsProvider({
  clientId: "my-service",
  clientSecret: "s3cr3t",
  expectedIssuer: "https://auth.example.com",
});

const transport = new StreamableHTTPClientTransport(
  new URL("https://mcp.example.com/mcp"),
  { authProvider: provider },
);

const client = new Client(
  { name: "my-service", version: "1.0.0" },
  { capabilities: {} },
);

await client.connect(transport);
const tools = await client.listTools();
await transport.close();
```

After `client.connect(transport)`, make calls such as `client.listTools()`, and finish with `transport.close()`. The wiring is identical if you swap in `PrivateKeyJwtProvider` to authenticate with a JWT private key instead of a secret. In both cases the SDK takes care of acquiring and refreshing the access token.